At the end of every month, Imani, a freelance bookkeeper, drags a stack of PDF invoices into Claude on the web, copies the totals out and pastes them into her spreadsheet. The carrying back and forth takes longer than the thinking.

In the Claude desktop app, Claude can work in the folder itself. Giving access takes two steps:

1. From the message box, add the folder.
2. Allow Claude to edit the files in it.

With that permission, Claude reads what it needs from the folder and saves the finished work back there, so uploading and dragging are no longer part of the job. Imani can ask, "Pull the numbers from these PDF invoices into one spreadsheet," and later ask Claude to add each month's new invoices to the same spreadsheet as a running record. A folder task like that can later run on a schedule.